**Our deploy script runs every vault credential through the OAuth validation endpoint. Can the new `wag` ones go in the same loop?**

Leave them out. The Claude Managed Agents validation endpoint for OAuth credentials doesn't support credentials of type `wag`. That type is a workload authorization grant, the beta feature that lets an agent call an MCP server as itself with no secret for you to store.

Creating the credential isn't a check either, because that step doesn't contact the server. To verify a `wag` credential, run a session that references its vault, send a message that requires one of the server's tools, and look for an `agent.mcp_tool_result` event containing the tool's output.